Does your integration spot failed plugin updates by checking the scan result? That check needs revising. Starting January 7, 2027, updates that come from Git to member-owned plugins could wait for their content scan while members stayed on their existing version. Not every organization gets the change at once, because the rollout is gradual. The affected code is any Plugins API code that looks for update failures in a plugin's scan result.